**What skill scripts are good for**

Scripts bundled in an Agent Skill's directory are particularly useful in three situations: environment validation, data transformations that need to be consistent, and operations that are more reliable as tested code than as generated code. In Claude Code such a script can execute without its contents entering context, so only its output consumes tokens, and the SKILL.md should direct Claude to run it, not read it.